For an agent that stays responsive during long tool calls, a Python program using Claude Managed Agents adds one extra keyword argument when it creates the session. The method is in the SDK's `beta` namespace, and the value is a dictionary whose `type` is `"enabled"`:

```python
session = client.beta.sessions.create(
    agent=AGENT_ID,
    environment_id=ENVIRONMENT_ID,
    async_tools={"type": "enabled"},
)
```

Here `AGENT_ID` and `ENVIRONMENT_ID` identify the agent and its environment, and the added field, `async_tools`, is what enables the feature. Use the latest SDK version, as an older one lacks the field.